A request that states what Claude should do, where it should do it, and what the person wants to review first was the model for asking Claude to act that a December 18, 2026 live session planned to teach. That lesson, listed as "How to ask for action," belonged to a webinar on connectors, which join Claude to everyday email, calendar, files and chat. Anthropic and its partner Andela named the webinar "Connectors: put Claude to work in the tools you use every day."